Daniel teaches an evening programming course and wants every student to get the same code review plugin for Claude Code in VS Code. Later he plans to hand out a plugin of his own, so he wants a link he can adapt.

The Claude Code VS Code extension's `install-plugin` URL covers both. This link points to the `code-review` plugin in Anthropic's official marketplace:

```text
vscode://anthropic.claude-code/install-plugin?plugin=code-review&marketplace=anthropics/claude-plugins-official
```

For his own plugin, Daniel keeps the start of the URL and changes two values. After `plugin=` goes the name under which his marketplace lists the plugin. After `marketplace=` goes that marketplace's source, such as a GitHub `owner/repo`, and not its name. A student who opens either link lands in the plugins dialog, and the plugin installs only after the student picks a scope.